**Q: I assume the `rect` numbers from `extract_form_field_info.py` can be laid straight onto the page PNGs, with y=0 at the top. Correct?**

No. In the pdf skill of the research-agent demo (anthropics/claude-agent-sdk-demos), `extract_form_field_info.py` reports each field's `rect` bounding box as [left, bottom, right, top] in PDF coordinates, and in that system y=0 is the bottom of the page. The values aren't image coordinates. The skill's FORMS.md has Claude convert the PDF to PNG images and analyze them to determine the purpose of each form field, and it attaches this instruction: "make sure to convert the bounding box PDF coordinates to image coordinates". Do that conversion before matching a `rect` to a spot on a page image.